**If the sandbox is mine, does tool output stay in my network? (self-hosted Claude Managed Agents)**

Not when the output is a tool result. In self-hosted Claude Managed Agents, tools run on your infrastructure, but tool results become part of the conversation, and the conversation goes to the model.

Take an agent that is asked to fix a failing test. It uses the `bash` tool to run the test suite. A worker, the program that takes work from the server, runs the command in your sandbox, and the output becomes the tool result. When the agent next needs the model, the server (`cma-server`) makes a model call that contains the conversation so far. The command is in that call as a tool input, and the test output is in it as a tool result.

The recipient is the inference provider, meaning the service that the server sends model calls to. If you haven't configured one, the Claude API is the default, so the command and its output leave your network for the Claude API.

You can choose another recipient. Model calls can go to Amazon Bedrock, Claude Models on Google Cloud (Google managed), Microsoft Foundry, or your own model gateway. The provider that you configure then receives the conversation, tool inputs and tool results included.

A change of provider also affects what the server authenticates with. The inference credential might be a Claude API key, the credential of your cloud provider, or the token that your model gateway accepts, depending on where the calls go.